A teammate reviewing a pull request for a trivia-night question writer balks at one line: the server role can mint identity tokens on `"Resource": "*"`. Could any code on that server request tokens for any destination?

Claude Platform on AWS needs that permission because its gateway calls AWS STS as the caller to get a JWT for Anthropic. The managed policies `AnthropicFullAccess`, `AnthropicLimitedAccess`, and `AnthropicReadOnlyAccess` narrow it. They allow `sts:GetWebIdentityToken` only when the gateway makes the call and names one of Anthropic's two audiences, `https://api.anthropic.com` or `https://platform.claude.com`. A custom policy can apply the same limits:

```json
{
  "Effect": "Allow",
  "Action": "sts:GetWebIdentityToken",
  "Resource": "*",
  "Condition": {
    "ForAnyValue:StringEquals": {
      "sts:IdentityTokenAudience": [
        "https://api.anthropic.com",
        "https://platform.claude.com"
      ]
    },
    "StringEquals": {
      "aws:CalledViaLast": "aws-external-anthropic.amazonaws.com"
    }
  }
}
```

The role also needs `sts:TagGetWebIdentityToken`; lacking either action causes a 403 `permission_error`.